An attorney opening a drafted status email to outside counsel should meet a review reminder before anything goes out. To make that happen, Anthropic's litigation-legal plugin (in the claude-for-legal repository on GitHub) has Claude add a closing note to each markdown draft, placed right under the body and ahead of the run metadata. Whoever sends the email removes the note first. The `/oc-status` skill, which produces these drafts, calls this note the "send gate."